**`Anthropic.ToolUnion` → what, on the beta Messages call? TypeScript, async tools.**

It becomes `Anthropic.Beta.BetaToolUnion`. A TypeScript async tools program that calls `client.beta.messages.create` uses four beta types:

- `Anthropic.Beta.BetaToolUnion` for the tools, including the wait tool
- `Anthropic.Beta.BetaMessageParam` for messages
- `Anthropic.Beta.BetaToolResultBlockParam` for tool results, including those with `status: "running"`
- `Anthropic.Beta.BetaContentBlock` for content blocks

```typescript
const tools: Anthropic.Beta.BetaToolUnion[] = [
  { type: "wait_20261101", name: "wait", max_wait_seconds: 600 },
];
```

Apart from these names and the `create` call, the program is unchanged. Async tools, which answer a slow call immediately and send its result later, don't require the beta call on the Claude Messages API. You need it only for a beta feature such as server-side `fallbacks`, along with that feature's beta header.